An admin who connected a personal login for Claude would let every person in the Slack channels where that connector applies use the login through Claude. Whatever credential is supplied becomes the account Claude acts as in the tool. The pattern to follow for a Claude Tag connector avoids both personal logins and shared bot keys: make a new identity just for the agent, under the admin's control. This is the dedicated account per service.